Wedding season is over, and the developer of a seating-chart planner retires this year's assistant with one Python SDK call. She assumes that the records of its past runs disappear along with it.

```python
archived = client.beta.agents.archive(agent.id)

print(f"Archived at: {archived.archived_at.isoformat()}")
```

In Claude Managed Agents (beta), this call acts on the agent, which is the reusable, versioned configuration of model, system prompt and tools. Archiving makes the agent read-only and cannot be undone. New sessions can no longer reference it, while existing sessions continue to run.

The runs themselves are sessions, and a session is a stateful resource: its transcript persists until you delete it. A finished seating chart does not end that persistence. If she wants last summer's transcripts gone, she has to delete them herself. If she wants to reread them while planning next season's system prompt, leaving them undeleted keeps them.